A subtitling studio will build its production agent on the 17-tool desktop-control set, `computer_toolset_20260801`. To preview it, an engineer starts Anthropic's computer use reference implementation (https://github.com/anthropics/claude-quickstarts/tree/main/computer-use-demo) and begins searching the code for the place to swap the tool definition.

The switch is in the web interface, and it takes two steps:

1. Choose a model that supports the toolset, such as Claude Opus 5.5.
2. In the sidebar, find **Tool Versions** and select `computer_toolset_20260801`.

The model comes first because support differs. Claude Opus 4.7, Claude Opus 4.6, Claude Sonnet 4.6 and Claude Opus 4.5 support computer use only through `computer_20251124`, which requires a beta header. Some models, such as Claude Opus 5.5 on the Claude API, accept only `computer_toolset_20260801` and return a 400 error for earlier versions.